**What does essay feedback look like in `/law-student:bar-prep-questions`? Is there a verdict?**

There is, at the end. This skill from Anthropic's claude-for-legal repository gives Claude a feedback template that counts issues spotted as X of Y, lists the missed ones as points left on the table, and rates each issue's rule statement as accurate, close or wrong. Comments on analysis and organization follow. The closing verdict is pass, borderline or not yet, together with what to fix.

```markdown
## Essay feedback

**Issues spotted:** [X] of [Y]
**Missed:** [list — these are points left on the table]

**Rule statements:** [Accurate / close / wrong — for each issue]

**Analysis:** [Did they actually apply, or just list rule + facts?]

**Organization:** [Clear or muddled]

**If this were graded:** [Pass / borderline / not yet — with what to fix]
```